A ticket lands with a Microsoft administrator: "Please create the app so staff can use Claude with Outlook." She has the right role but is unsure what to pick on the first form, and her portal's wording doesn't match a coworker's screenshot.

The request concerns the Microsoft 365 connector for Claude Desktop in Claude for Government, which needs an app registration in the agency's tenant. In the Microsoft Entra admin center, she does the following:

1. Open **App registrations** from the left navigation and select **+ New registration**.
2. Under **Supported account types**, choose **Single tenant only - {your organization}**.
3. Leave **Redirect URI** blank and select **Register**.

The mismatched screenshot has a simple cause: older portal versions label the same option **Accounts in this organizational directory only (Single tenant)**. The redirect URIs are added afterward, on the app's **Authentication** page.